# Troubleshooting: "Allow for all tasks" is grayed out in Claude Cowork

**Applies to:** Claude Cowork on Team and Enterprise plans.

**Symptom.** A member sees Cowork's approval dialog for a connector tool, but "Allow for all tasks" is grayed out. A tool that the member previously set to always allow may also ask for approval again in each task.

**Cause.** The organization setting **Allow "Always allow" for connector tools** is off, which is its default state. This setting determines whether members can skip per-task approval for write-capable connector tools in Cowork. While it is off, the option stays grayed out, and always-allow preferences saved earlier for write tools aren't honored.

**"Our tool policy already allows this tool."** Organization-wide tool policies don't change the outcome. The option is grayed out even for tools that those policies allow.

**"This tool only reads data."** A read-only tool is exempt only when its connector annotates it as read-only. Most custom connectors don't annotate their tools, and on those connectors every tool is gated, including tools that only read.

**"The member's custom role grants this."** On Enterprise plans, the setting works alongside custom role grants, and the most restrictive layer wins. A role grant can't override the organization setting.

**Resolution.** To let members skip per-task approval for these tools, turn on **Allow "Always allow" for connector tools** in **Organization settings > Cowork**, under **Permissions**. Until it is on, members approve the gated tools task by task. Enterprise organizations should also review their custom role grants, because a more restrictive grant still prevails after the setting is on.